**Q: I heard Anthropic published the actual skill file that Claude uses to query its data warehouse. Is that true?**

Not the file itself. The appendix of Anthropic's article "How Anthropic enables self-service data analytics with Claude," dated June 3, 2026, gives a skeleton of the company's main warehouse skill. It keeps the real file's structure but replaces internal specifics with bracketed placeholders such as `[warehouse]` and `[owning team]`. Anthropic says the skeleton isn't meant to be copied verbatim; it shows the kinds of sections the team found worth writing down. In its Description block, the skill calls itself "The single source of truth for safe and effective [warehouse] querying," and notes that other skills reference it for query execution guidance.